**Which tools does the Wyndham plugin expose to Claude? I assume one of them makes the reservation.**

None of the listed tools is named for booking. The Wyndham Hotels and Resorts plugin for Claude provides four tools, which its Claude marketplace listing names as:

- `price_check`
- `read_guide`
- `render`
- `search`

The listing gives these four names without individual descriptions. On reservations, it says that users explore their options within Claude and then continue to Wyndham Hotels & Resorts to book directly.